"Two thousand dollars measured how?" writes the controller of a car-wash membership platform in the margin of an engineering memo. The memo says that automated reviews of the company's agent sessions halt at a daily dollar figure, but it doesn't say which prices are used to add up the dollars.

The answer for risk detection in self-hosted Claude Managed Agents is list prices. Checks, the passes that review agent sessions, stop at a daily spend limit of $2,000 USD, and list prices are the yardstick for spend against that limit.

The engineer revises the memo to read "$2,000 USD per day at list prices" and adds a separate sentence on billing: each review calls Claude Haiku 5.5 through the server's inference provider, and that provider bills for the calls. For the model's rates on the Claude API, the memo points to Model pricing.